Before writing any code, Amara, a freelance developer, wants to know what ready-made material exists for giving her Claude Code plugin a configuration file. The plugin-settings skill in Anthropic's plugin-dev toolkit bundles three examples: a read-settings hook, a create-settings command and templates. It adds two reference docs, parsing-techniques and real-world-examples, and two utility scripts, `validate-settings.sh` and `parse-frontmatter.sh`. Each skill in the toolkit lists trigger phrases, the wording meant to load it. For plugin-settings these include "plugin settings", "store plugin configuration", ".local.md files", "plugin state files", "read YAML frontmatter" and "per-project plugin settings". Amara can use one of them in her request, such as asking how to store plugin configuration.